OpenAPI's `nullable` is not a JSON Schema keyword, and it returns a 400 in a structured outputs schema sent to Claude Opus 5.6 or Claude Sonnet 5.6. Replace it with a type list:

```json
{"type": ["string", "null"]}
```

Next to `enum`, `const` or `allOf`, the replacement is `anyOf` with `{"type": "null"}`:

```json
{"anyOf": [{"type": "string", "enum": ["celsius", "fahrenheit"]}, {"type": "null"}]}
```